`data` and `next_page` are the two top-level fields of a successful (200) response from Get Chat Project Usage, the beta Claude API endpoint `GET /v1/organizations/analytics/apps/chat/projects`. The response is a JSON object. `data` is an array of project activity rows. `next_page` is an opaque cursor, a string that points to the following page of results, and it is null when there are no more results. The endpoint is open to organizations on a Claude Enterprise plan and requires an API key with the `read:analytics` scope.